**`server_tool_use`, `tool_search_tool_result`, `tool_use`: one assistant turn**

`server_tool_use`, `tool_search_tool_result` and `tool_use` are the blocks in a Claude API response when Claude 4.5 or a later model runs the tool search tool and then calls what it found. They hold the search call, its results, and the call to the discovered tool:

```json
{
  "role": "assistant",
  "content": [
    {
      "type": "server_tool_use",
      "id": "srvtoolu_01ABC123",
      "name": "tool_search_tool_regex",
      "input": { "pattern": "weather", "limit": 10 }
    },
    {
      "type": "tool_search_tool_result",
      "tool_use_id": "srvtoolu_01ABC123",
      "content": {
        "type": "tool_search_tool_search_result",
        "tool_references": [{ "type": "tool_reference", "tool_name": "get_weather" }]
      }
    },
    {
      "type": "tool_use",
      "id": "toolu_01XYZ789",
      "name": "get_weather",
      "input": { "location": "San Francisco", "unit": "fahrenheit" }
    }
  ],
  "stop_reason": "tool_use"
}
```

The turn ends with `stop_reason: "tool_use"`.